**Q: Do I need to rebuild my connectors, skills and scheduled tasks for unified Claude?**

No. When a Claude Enterprise organization moves to unified Claude, which joins chat and Cowork in one experience, your connectors, skills and plugins carry over, and most scheduled tasks keep running with no changes. Two caveats involve your own machine. Some local tools work only while the Claude desktop app is open on your computer. A scheduled task that uses files or tools on your computer needs that computer to be on and the Claude desktop app to be open. For example, a weekly task that reads a spreadsheet from a folder on your laptop needs the laptop on and the app running.